**Do added or removed tools survive compaction in the Ruby tool runner?**

*I use both `add_tools` and `compact_before_next_turn` on the Anthropic Ruby SDK's beta tool runner with `claude-sonnet-5-6`. Will summarizing the conversation wipe my tool changes?*

Normally no. Compaction (the `compact-2026-09-04` beta) replaces the runner's messages with a summary. An `#add_tools` or `#remove_tools` change (the `inline-tools-2026-09-15` beta) made on the same turn as `#compact_before_next_turn` goes out with the compaction request, unless that turn ends the run. The tools you added or removed stay that way for the runner afterward.

One rare case needs care. If a compaction response comes back without `tool_changes` even though the summarized messages added or removed tools, the model goes back to the tools in `tools:`, and the runner does not detect it. Call `#add_tools` / `#remove_tools` again after that compaction to restore the change.